**The README for Claude Code's ruby-lsp plugin is pretty short. Where do I go to read more about the language server?**

Two links appear under the More Information heading of the ruby-lsp plugin's README in Anthropic's claude-plugins-official repository. One is the Ruby LSP website at https://shopify.github.io/ruby-lsp/. The other is the GitHub repository Shopify/ruby-lsp, at https://github.com/Shopify/ruby-lsp. The plugin's own README sticks to a few basics for using this Ruby language server with Claude Code: the supported file extensions, installation via gem or Bundler, and the requirement of Ruby 3.0 or later. For further detail, it sends readers to those two addresses.